**Open Verification Portal: access from AWS and Google Cloud**

**Open Verification Portal** is the control on the Grants or Programs page of the Claude Console (https://platform.claude.com/settings/grants) that leads to the portal where an admin accepts the Platform Zero Data Retention terms. Two cloud offerings use it:

* **Claude Platform on AWS:** sign in to the Claude Console from AWS with the **Admin** role, then click it.
* **Claude Models on Google Cloud (Anthropic managed):** open the Claude Console from Google Cloud, then click it.